**I use Claude Code on my Pro plan. Do Anthropic's commercial server location rules apply to me?**

I read that traffic may go to the US, Europe, Asia and Australia with storage in the US. Claude Code is a developer tool, so I figured that describes my setup.

**Answer:** That description was written for Anthropic's commercial products, such as Claude Enterprise and the Anthropic API. Claude Pro is a consumer product, along with Claude Free and Claude Max, and using Claude Code from an account on one of those plans keeps you in the consumer category. Anthropic covers the consumer products in a separate Privacy Center article, so look there for your Pro account instead of relying on the commercial statements about server location and traffic routing.